**Q: Newbie question: is `fromEnv()` only for some of the cloud backends in the Anthropic Java SDK? And once I have a backend object, where does it go?**

All six have it. A `Backend` is the platform-specific class that connects the SDK to a cloud provider, and each one offers both `fromEnv()` and `builder()`. The classes are `FoundryBackend`, `VertexBackend`, `BedrockBackend`, `BedrockMantleBackend`, `AwsBackend` and `GoogleCloudBackend`. The last two are in beta.

Whichever way you create the backend, hand it to `.backend()` on `AnthropicOkHttpClient.builder()`. For Microsoft Foundry:

```java
AnthropicClient client = AnthropicOkHttpClient.builder()
    .backend(FoundryBackend.fromEnv())
    .build();
```

The backend classes ship in separate dependencies, so install the matching platform artifact (here `com.anthropic:anthropic-java-foundry`) alongside the base `anthropic-java` dependency.